**Q: I assume the version of Claude inside Slack is a stripped-down chatbot that can only see the Slack conversation. Right?**

A: No. According to Anthropic's October 1, 2025 announcement, Claude in Slack, the app that adds Claude to a Slack workspace, gives you all the capabilities you already use in Claude. That includes web search, document analysis and your existing connections, meaning the outside tools you have already linked to Claude. Because those connections carry over, Claude can pull context from your docs, your emails and any other connected tools without you leaving Slack. Anthropic gives analyzing shared documents and drafting responses to critical messages as examples of work you can do where you already are.